The Gem MCP, which connects Gem recruiting data with Claude through the Gem plugin in the Claude marketplace, includes six tools for recruiting records:

```
get_application
get_job
get_opening
get_person
get_tasks
add_note_to_person
```

Five of the names begin with `get_` and refer to an application, a job, an opening, a person and tasks. The sixth is named for adding a note to a person. These six are part of the 24 tools on Gem's listing.